**Where a skill's documentation belongs**

People browsing a GitHub repository that distributes a Claude skill still need something to read, so a README at the repository level is appropriate. Within the skill folder itself, documentation has two homes only: the SKILL.md file and the references/ directory. Anthropic's guide to building skills for Claude states this as its "No README.md" rule, which bars that file from the skill folder while keeping the repo-level one for humans.